# How to Work Through the zoom-meeting-sdk-macos Skill Files

A developer who wants Zoom meetings inside a native macOS app can follow the reading order in the `zoom-meeting-sdk-macos` skill. The skill is for apps built on the Zoom Meeting SDK, and it belongs to the partner-built Zoom plugin for Claude in the anthropics/knowledge-work-plugins repository on GitHub. Its main file is `partner-built/zoom-plugin/skills/meeting-sdk/macos/SKILL.md`, which links to nine supporting files under the heading "Start Here".

1. Open `macos.md`, the first file in the list.
2. Read `concepts/lifecycle-workflow.md` for the lifecycle workflow.
3. Continue with `concepts/architecture.md` for the architecture.
4. Study `examples/join-start-pattern.md`, the example pattern for joining and starting meetings.
5. Look through `scenarios/high-level-scenarios.md` for high-level scenarios.
6. Consult `references/macos-reference-map.md`, the macOS reference map.
7. Check `references/environment-variables.md` for environment variables.
8. Review `references/versioning-and-compatibility.md` for versioning and compatibility.
9. Finish with `troubleshooting/common-issues.md`, which handles common issues.

One more file sits outside the numbered list, under the heading "Operations". It is `RUNBOOK.md`, which the skill describes as a "5-minute preflight and debugging checklist" for these macOS integrations.

The skill also points to three key sources beyond its own folder. Zoom's documentation is at https://developers.zoom.us/docs/meeting-sdk/macos/, the API reference is at https://marketplacefront.zoom.us/sdk/meeting/macos/annotated.html, and a broader guide is the `SKILL.md` one directory up (`../SKILL.md`).